**`auto` and `none`: `tool_choice` values that suit either thinking type**

`auto` and `none` are the two `tool_choice` values in the Claude API that work with adaptive thinking and also with extended thinking (deprecated). Of the pair, `auto` is the one to use when Claude should think before it calls a tool, and the prompt should then say when the call is wanted. Neither value is the way to guarantee a format. For a guaranteed shape of the tool input or the answer, use strict tool use or structured outputs.